An IT administrator at a design agency keeps a spreadsheet of the outside apps that colleagues have approved, and he updates it by asking around.

The Claude Compliance API's activity feed records those approvals. An OAuth connection is the consent given to an OAuth app. `platform_oauth_connection_granted` appears when a member of the organization approves an app's request to connect, and `platform_oauth_connection_revoked` appears when the consent is revoked, so the app can no longer get new tokens through it.

```http
GET /v1/compliance/activities?activity_types[]=platform_oauth_connection_granted&activity_types[]=platform_oauth_connection_revoked
```

Subtracting revocations from grants does not give him a reliable list of live connections, because not every revocation is recorded. A revocation made by the app, or by the organization that registered the app, is recorded, if at all, only in that registering organization. A grant with no matching revocation in his feed may therefore already be inactive.